Olu maintains an MCP client and wants to contribute where people ship actual code and proposals, not only talk. He remembers the old steering channels for SDKs and the registry and wonders what became of them.

A Model Context Protocol Working Group is the kind of group that produces deliverables, meaning SEPs or community-owned implementations. The suggested migration path in SEP-1302 (created 2025-08-05, Final) made these Steering groups Working Groups: all official SDK groups, Registry, Documentation, Inspector and Server Identity. Agents was also mapped to a Working Group, for Long Running / Async Tool Calls, with an open question about adding an Agents Interest Group on top. Governance was listed as a Working Group too, or for retirement if no more work remained. Olu can use this list as a starting map, remembering that it was a suggested plan in a historical record.